**I want the summary written when my app finishes a phase of work, not at some token count. Am I stuck with the automatic version?**

No. Claude Platform supports two kinds of compaction side by side, and what separates them is who picks the timing. On-demand compaction leaves that choice to you as the developer: you decide when the summary gets written, which matches your phase-based plan. Threshold compaction is the automatic kind: you set a token threshold on ordinary requests, and the API summarizes older context by itself once input tokens reach it.

Threshold compaction is a beta feature (header `compact-2026-01-12`, edit type `compact_20260112`) and starts at 150,000 input tokens by default in the Messages API.